**How Brainlabs layered Claude Cowork and skills**

Brainlabs, a media agency, structured its Claude deployment in two layers, according to Anthropic's case study. Claude Cowork, where employees hand off recurring tasks to Claude, served as the foundation. Skills, the custom extensions of Claude's capabilities that employees wrote, formed the layer on top. Brainlabs also ran workshops that walked strategists, planners and creative leads through how Claude could plug into the tools they were already using.